Zero Data Retention (ZDR) together with Claude's most capable models became an option for eligible organizations on November 23, 2026. It was offered in beta in three places: Claude Models on Google Cloud (Anthropic managed), Claude Platform on AWS, and Claude Platform. Workspaces that relied on Anthropic-managed storage were left outside it. The offering is called Enterprise Frontier Safeguards (EFS).